The displayed account's ID goes into the form on a connector's permission screen, the page where a person allows an OAuth client such as Claude to access their account. When the form arrives, your authorization server compares that ID with the account logged in to this browser's session and continues only on a match. If they differ, show your login page, or show the screen again for the logged-in account. Sign-up with Claude (beta) calls for this check because someone can trick a browser into logging in to the wrong account, for example with an emailed sign-in link.